**Questions and answers: `#add_tools` in the Anthropic Ruby SDK tool runner**

*What is it?* A method of the beta runner created by `client.beta.messages.tool_runner`. It adds tools mid-conversation and requires `betas: ["inline-tools-2026-09-15"]`.

*What can be passed?* One or more of the things that `tools:` holds. Whichever kind it is, the whole definition is sent.

*How soon can an added `Anthropic::BaseTool` be called?* From the request that carries its definition.

*What if a tool with that name is already there?* The added `Anthropic::BaseTool` takes its place straight away. If the message being handled already contains a call to that name, the new tool is the one that runs.

*Does the runner execute a raw definition?* Never. It forwards the definition as given. This applies to server tools, for example:

```ruby
runner.add_tools({type: "web_search_20250305", name: "web_search"})
```

It applies as well to client tools that have nothing to run behind them, and a call to one of those gets the "not found" error result. A raw definition also prevents a same-named tool from running.

*Is adding an `mcp_toolset` enough to use an MCP server?* No. The server must also be in `mcp_servers:`, a parameter that `#add_tools` does not change.

*Does an added tool survive compaction?* Compaction, scheduled by `#compact_before_next_turn` under the `compact-2026-09-04` beta, replaces messages with a summary. A change made on the same turn as that call is sent with the compaction request, and for the runner the tools stay added or removed afterward. Rarely, the compaction response lacks `tool_changes` even though the summarized messages changed tools. In that case the model falls back to `tools:` without the runner detecting it, and you repeat the `#add_tools` or `#remove_tools` call to bring the change back.